Dmitri supervises a commercial lending desk, and he wants to explain to his board why a single application takes so long. Anthropic's financial services guide to building autonomous AI agents uses this very case and asks two questions about the last commercial loan application: how many systems did it touch, and how many people had to move data between them by hand? Each of those handoffs, the guide says, adds hours, introduces errors, and frustrates both the team and the customer. Multiplied over thousands of transactions, the guide puts the result at millions in preventable costs, together with burned-out employees who could be doing more valuable work. Dmitri can trace one recent application, count the systems and the people involved, and present those handoffs to the board.